Aiwyn Tax is a plugin listed in the Claude marketplace. It was formerly called Column Tax, and its listing carries the title "Aiwyn Tax (formerly Column Tax)". The plugin estimates a user's federal and state taxes, and the calculation is done by Aiwyn's tax engine. Its tagline in the marketplace reads "Estimate your federal & state taxes with Aiwyn's tax engine".